A freelance integrator working for a veterinary clinic has permission to read opt statuses on its Zoom Phone texting campaign, and now needs the matching list for numbers tied to the clinic's SMS consent. He wonders whether the scope he already has applies. The granular scopes reference in the Zoom plugin for Claude (under `partner-built/zoom-plugin` in anthropics/knowledge-work-plugins) maps each Zoom API endpoint to its OAuth scopes and lists SMS Consent as a group of its own.

Its endpoint, "List opt statuses of phone numbers assigned to SMS consent", uses `phone:read:sms_consent_number_opt_status:admin` or `phone:read:sms_consent_number_opt_status:master`. The resource contains `sms_consent`, whereas the campaign endpoint's scope is `phone:read:sms_campaign_number_opt_status:admin` or `:master`. The names differ by a single word, so he adds the consent scope to the app's list.